**Questions and answers about the KARP Inspector Lite plugin**

*What is KARP Inspector Lite, and where is it listed?*
It is a plugin with a listing in the Claude marketplace. The listing's description opens with the words "Semantic codebase search for Claude Desktop."

*Which Claude application is it for?*
The listing names Claude Desktop as the application that KARP Inspector Lite serves.

*What does semantic search mean in this case?*
It means searching a codebase by meaning. The plugin is described as letting users find code by what the code means, and not only through keywords.

*Does a user need an API key?*
According to the marketplace listing, no. The listing says that KARP Inspector Lite needs zero API keys.

*How much setup is involved?*
The listing claims none. It pairs the two points in a single sentence: "Zero API keys, zero setup."

*How many tools does the plugin provide?*
KARP Inspector Lite provides nine tools. Arranged alphabetically, they are `file_diff`, `file_history`, `file_outline`, `grep_code`, `index_project`, `project_stats`, `reindex_file`, `search_code` and `set_project`.

*Which of the tool names refer to indexing?*
Two of the nine names contain "index": `index_project` and `reindex_file`.

*Is `search_code` the only tool with "code" in its name?*
No. The plugin's tool list also includes `grep_code`, which the listing places directly after `search_code`.